**Captions in the Zoom Meeting SDK for Windows: the controller and its two features**

Anthropic's knowledge-work-plugins repository on GitHub contains the Zoom plugin, a partner-built Claude plugin for planning, building and debugging Zoom integrations. Among its files is an example guide for the Windows Meeting SDK, `skills/meeting-sdk/windows/examples/captions-transcription.md`, which shows how to implement closed captions and live transcription in C++.

According to that guide, the Meeting SDK offers two related caption features. Manual closed captions depend on a person: the host assigns someone to type the captions. Live transcription is automatic speech-to-text, and translation is optional with it. When multi-language translation is enabled, both features support it.

A single interface, `IClosedCaptionController`, provides both. An application reaches it through the meeting service, `IMeetingService`, whose `GetMeetingClosedCaptionController()` method returns the `IClosedCaptionController`.

The guide's architecture overview lists six methods on the controller:

- `SetEvent(IClosedCaptionControllerEvent*)`, which takes a pointer to an object implementing the caption event interface
- `EnableCaptions(bool)`, which takes a boolean
- `StartLiveTranscription()`, which takes no arguments
- `SetMeetingSpokenLanguage(int)`, which takes an integer
- `SetTranslationLanguage(int)`, which also takes an integer
- `SendClosedCaption(const zchar_t*)`, which takes a `zchar_t` string

The spoken language and the translation language have separate setters, and each setter has an `int` parameter. `StartLiveTranscription()` is the only one of the six with an empty parameter list.